Before v2.1.196, Claude Code deleted a transcript that it misread as empty on restart. From that version, the file was kept and renamed with an `.orphaned-` suffix. Version 2.1.196 also labeled interactive sessions that nobody had named: session listings and `claude agents --json` showed them under a default name such as `my-app-3f`. The `claude agents` command is the entry point to agent view, the research-preview screen for background sessions.